**Can the model credential be hidden from the session?**

Having locked every host secret away from coding sessions, security engineer Ravi tries to do the same with the key used to call Amazon Bedrock. In Claude Code self-hosted environments (public beta on Team and Enterprise plans), hardening can't keep this credential out. Claude Code runs inside the session, so its Bedrock or Google Cloud Agent Platform credential must be readable there.

Shell commands that Claude runs, Claude Code hooks, and stdio MCP servers inherit the session's environment and run as the same user, so they can read credential variables and files. Anyone who gets code running in a session, including through prompt injection, can use the credential at the organization's cost while it remains valid.

Ravi limits its reach instead. He attaches the narrowly scoped model policy (or, on Agent Platform, a role holding only `aiplatform.endpoints.predict`) to an identity that can do nothing else.